A time bucket in Claude's Usage and Cost Analytics API (beta) is a UTC interval set by the optional `time_bucket_width` parameter, which takes `1m`, `1h`, or `1d`. Every combination of grouped dimensions is split across these intervals, and each row's `starting_at` and `ending_at` become the bounds of its bucket. The Python SDK example prints those bounds for daily buckets:

```python
import anthropic

client = anthropic.Anthropic()

rows = client.beta.organization.analytics.usage.list(
    starting_at="2026-09-01T00:00:00Z",
    ending_at="2026-09-08T00:00:00Z",
    time_bucket_width="1d",
)

for row in rows:
    print(row.starting_at, row.ending_at, row.usage.total_tokens)
```